`FDA-Clinical-Protocol-Template.md`, which belongs to the clinical-trial-protocol skill in Anthropic's anthropics/healthcare repository, says that all versions of a clinical trial protocol should have both a version number and a date. For the date it asks for the international format, in the order day, month, year, and it asks that the month be written out. The example that the template gives is 23 June 2015.